"Active (verification required)" is the lifecycle status of Claude Mythos 5: the model is in service, and only organizations verified through Anthropic's verification programs may use it. Its retirement is listed as not sooner than June 9, 2027. That date is a lower bound rather than a scheduled shutdown day, and it falls one year after the model's release on June 9, 2026.